A banker working on a deal has transaction documents to review, comparable company analyses to build and pitch materials to prepare. Anthropic built a Cowork plugin so that Claude can help with these three deal workflows, and introduced it in the "Cowork and plugins for finance" announcement alongside four other finance plugins. It is called the investment banking plugin.